**Q: Someone in my district mentioned an Anthropic course for people who train teachers on AI. Is that a real thing, and how big is it?**

Yes. The course is called "AI Fluency for pK-12 Train the Trainer", and it is hosted on Claude Academy, Anthropic's course site at academy.claude.com. It is listed under Courses there. As for size, "AI Fluency for pK-12 Train the Trainer" is made up of four lessons, and each lesson is labeled with its position, such as "Lesson 3 of 4". When you look for it on Claude Academy, use the full title, including "pK-12" and "Train the Trainer", so that you open the right course.